A developer at a bank is launching a new workspace for a branch-locator assistant on Claude Platform on AWS. The bank has Enterprise Data Controls. She starts drafting a request to Anthropic so that staff views of the assistant's content get logged, and she pads the schedule for a reply.

The request isn't needed. Organizations with Enterprise Frontier Safeguards or Enterprise Data Controls don't have to request Access Transparency, the capability that records human views by Anthropic personnel as `anthropic_access` activities in the Compliance API Activity Feed. On Claude Platform, Claude Platform on AWS and Claude Models on Google Cloud (Anthropic managed), it turns on automatically for a workspace when certain steps are taken in that workspace. This path works per workspace, and workspaces where it isn't on get no records. She should confirm that it is on for the new workspace specifically.